A freelance developer has put a limit of so many requests per address on his no-login weather server for MCP clients. It works well for a colleague testing from her laptop, yet people using claude.ai in the browser all get throttled at the same moment.

The difference lies in how each host connects. The abuse-protection reference in the `build-mcp-app` skill, from Anthropic's `mcp-server-dev` plugin, says Claude Desktop, Claude Code and other MCP hosts connect directly from the user's machine, so they have distinct per-user IPs. Per-IP rate limiting therefore works for these direct-connect clients.

Traffic from claude.ai is proxied through Anthropic's egress, so all web users share a small set of IP ranges. For them, a server can only limit the aggregate Anthropic pool. The reference handles this with a separate, larger rate-limit bucket for Anthropic's ranges and per-IP buckets for everyone else.